**My team records hour-long Zoom calls and I hate scrubbing through them. Someone told me the Zoom connector for Claude can point to the spot where a subject came up. Is that right?**

That's right. According to the Claude marketplace listing for Zoom for Claude, users of the connector can ask questions to quickly locate the exact moment a topic was discussed in a meeting recording. You pose the question in conversation, for example asking when the budget came up in a recorded planning call. The same Zoom for Claude connector also gives access to a recording's transcript, summary, next steps, and playback link, so those resources are available for the recording you asked about.